**Q: Claude Code Agent results: a teammate's `agent_id` no longer looks like `name@team`. Where did the address go?**

It stays in `teammate_id`. Claude Code 2.1.290 changed an in-process teammate's `agent_id` in Agent results to hold its agent ID, so code that needs the `name@team` address should read `teammate_id`. In the same change, TeammateIdle hooks stopped firing from a teammate's subagents or forks.

The release before it, Claude Code 2.1.289, had added three related things: `agent.spawn` for teammates, one agent id across plugin hook events, and idle and waiting states in `$.agent.list()`.